At the end of term, an online music school's admin page pulls the history of every practice-feedback session. The page hangs for close to a minute and then shows a `529` error. The developer's patch retries immediately in a tight loop, which only sends more requests.

On a self-hosted Claude Managed Agents server, list requests can time out under load. The server holds such a request for up to 60 seconds and then returns `529`. The response includes a `retry-after-ms` header, and the client should wait for the time given there before it retries.

Two changes reduce the load itself: request smaller pages, and send fewer requests at once. For the admin page, that means fetching modest pages one after another and not requesting every teacher's list in parallel.